**Validation of the `--json-schema` value**

The `--json-schema` flag of Claude Code, used with `claude -p --output-format json` to get output in a specific shape, requires a valid JSON Schema as its value. When the value isn't valid, `claude` exits with the message below, and the validator's diagnostic comes right after it.

```text
Error: --json-schema is not a valid JSON Schema
```